**Plugin names in the Claude Code Analytics API**

The Claude Code Analytics API reports plugins from the official and community marketplace tiers by name, and reports every other plugin as `third-party`. Its cutoff is different from the one in Claude Code's OpenTelemetry plugin loaded event. That event shows only official-tier names as they are, and replaces community-tier and third-party-tier names with `third-party` unless `OTEL_LOG_TOOL_DETAILS=1` is set.